**How long can I dictate in the Claude Code VS Code extension? I like to hide the Claude panel while I talk through a problem.**

Hiding the panel shortens the limits:

| Panel | Time with no recognized words | Maximum length |
| :- | :- | :- |
| Visible | 60 seconds | 10 minutes after recording starts |
| Hidden | 15 seconds | two minutes after you hid it |

The visible-panel figures assume a working connection and microphone. For a long explanation, leave the panel visible while you dictate. If a recording ends after 60 seconds even though you were talking, speak closer to the microphone, reduce background noise, and confirm the dictation language matches the one you're speaking.